# How to Extract a Public Company's Historicals (Initiating-Coverage Skill, Task 2, Step 1)

These steps come from Task 2, Financial Modeling, of the initiating-coverage skill in Anthropic's anthropics/financial-services repository. Claude skips Step 1 when historical financials have already been extracted.

**1. Get the filing.** Search SEC EDGAR by company name or ticker, download the latest 10-K (annual report), and go to Item 8, Financial Statements and Supplementary Data.

**2. Create the workbook.** Name it `[Company]_Historical_Financials_[Date].xlsx`. It gets five sheets: "Historical Income Statement", "Historical Cash Flow", "Historical Balance Sheet", "Historical Metrics" and "Notes". Every line item of the three statements is extracted for 3-5 years.

**3. Fill the income statement.** Capture revenue (total, and by segment if disclosed), cost of revenue, gross profit, operating expenses split into R&D, Sales & Marketing and G&A, EBITDA, EBIT, interest, other income or expense, pre-tax income, income tax and tax rate, net income, and basic and diluted EPS and shares outstanding. Where EBITDA is not disclosed, compute it as EBIT + D&A.

**4. Fill the cash flow sheet.** Start operating activities from net income, then record depreciation and amortization, stock-based compensation, working capital changes (receivables, inventory, payables) and cash from operations. Add investing activities (CapEx, acquisitions), financing activities (debt issuance or repayment, equity, dividends), the net change in cash, and beginning and ending cash.

**5. Complete the other three sheets, then verify.** Confirm that all three statements cover 3-5 years, that numbers reconcile across statements (net income ties), and that key metrics are calculated correctly. The Excel file must be saved and must open, and data sources must be documented with 10-K dates and page numbers.